**Model-switch rules for thinking blocks: same everywhere, applied per source**

The model-switch rules of preserved thinking say which Claude model can read another model's thinking blocks, the reasoning returned on earlier turns. They are identical on every platform, so a pairing that holds on the Claude API holds on Amazon Bedrock or Microsoft Foundry. For a history built through several switches, apply the rules once per source model. Moving to Claude Sonnet 5.6, for instance, keeps Claude Opus 5.5's blocks and drops Claude Fable 5.1's from the same history.